**Q: How do I get audit findings from Claude as a list I can act on instead of paragraphs?**

Spell out the deliverable in your prompt. Tell Claude Opus 5.5 how to group the findings, for example Logo, Color, Legal and Claims, and which fields to return for each item: filename, issue, guideline value, asset value and confidence. Opus 5.5 follows a format instruction like that closely, so the audit comes back as a structured list instead of prose. In a Claude Cowork audit of image assets, the instruction can be as short as:

```
Group by violation type. For each one give me filename, issue, guideline value, asset value, and confidence.
```